Reviewers at a video streaming company keep asking the same thing about outage write-ups: how bad did errors get, and how slow were requests while customers were affected? The backend developer who writes them has been describing the spikes in words and wishes the charts came along with the draft.

In Claude Cowork, the Datadog connector handles this part of an incident postmortem. It attaches the error-rate and latency graphs for the impact window. She adds it the same way as the Slack and PagerDuty connectors, and she controls its permissions and access. The Datadog connector is optional, so a team without it can still draft the postmortem. Graph screenshots can also go in the working folder that Claude reads, alongside the postmortem template, the runbook, and any log exports.